A request for a shaft reaches Hana, a senior estimator, with the material left blank. If it turns out to be an alloy her plant doesn't run, the job is off. She worries that an automated check will assume the worst and reject it.

In the Claude for Manufacturing plugin, the customer-inquiry-intake skill lets only violations determinable from stated facts count as hard disqualifiers, the problems that stop its sequence with a no-bid recommendation. Anything resting on a missing field is just a scoring input for the bid/no-bid step, Step 6, because "a disqualifier inferred from a blank is a guess." Hana's blank material therefore does not stop the flow.

Softer concerns are handled the same way. Tight but achievable tolerances, an awkward material or a date that looks difficult carry forward as scoring input.